**Which Google Cloud project to link? Ask, don't guess**

Your Anthropic account team is who to ask about the right project, and that conversation comes before any further step. The question arises when an admin looks for the **Platform Zero Data Retention terms** in the Verification Portal and doesn't find them. On Claude Models on Google Cloud (Google managed), what may be needed first is a project linked for **Customer use**.